A city parking app answers permit questions with Claude through Microsoft Foundry. Its developer assumes that a message will land in her inbox before the model is ever switched off, so she has nothing else in place.

That assumption leaves a gap. Before a Claude model retires, Anthropic announces the retirement on its model deprecations page, and publicly released models get at least 60 days' notice. Anthropic also sends email, but to customers with active deployments of that model on the Claude API. Anyone on a cloud platform, even an Anthropic-operated one such as Microsoft Foundry, should check which retirement dates apply to them instead of relying on an email.

For the parking app, this means reading the model deprecations page regularly and looking for any date given under the Microsoft Foundry name, since requests to a retired model fail.